A Claude Code session can be held up by a claude.ai usage limit or by a question nobody has answered. For the first case, `autoContinueAtUsageLimit` waits in the open session and resumes the task automatically after the limit resets. For the second, `askUserQuestionTimeout` allows the question to auto-continue following idle time. Their scope is user or managed settings; project and local files are excluded.